Grace tracks spending for a small analytics firm. She estimates Claude API costs by counting the words stored in the firm's logs, and her figures for Claude Sonnet 5.5 keep coming in under actual usage.

The gap comes from extended thinking, the reasoning Claude does before answering. Thinking tokens are billed as output tokens, and the bill covers the full thinking, while the logs hold only the summary that the API returns. In one Claude Cookbook run on Claude Sonnet 5.5 at `"xhigh"` effort, usage showed 1595 output tokens, with roughly 518 estimated for the answer and a thinking summary of just 457 characters. The number to record is `response.usage.output_tokens`, which counts thinking plus final answer. In the Python SDK:

```python
import anthropic

client = anthropic.Anthropic()
response = client.messages.create(
    model="claude-sonnet-5-5",
    max_tokens=16000,
    thinking={"type": "adaptive", "display": "summarized"},
    messages=[{"role": "user", "content": "Analyze this funnel: ..."}],
)
print(response.usage.output_tokens)
```

Thinking is also billed under the default `"omitted"` display, where thinking text arrives empty.